**Questions and Answers: What to Ask Claude in the Analyze Phase**

*Why retrieve from two providers before analyzing one company?*
In Claude's single-company investment memo workflow, each provider covers a different need. Raw financial data comes from Daloopa. Competitive positioning comes from S&P Global, through peer comparisons and business relationship mapping. The combination supplies quantitative metrics along with competitive context. Both integrations must be enabled, and each provider may require a separate subscription or API key.

*Which calculations belong in a single-company analysis?*
Ask Claude to measure a segment's growth, such as Microsoft's cloud segment, against the growth of the whole company. Request the free cash flow conversion rate, which shows how efficiently the company turns earnings into cash. Have margins compared with the prior year and with the competitors identified during retrieval.

*Can Claude look for risks as well as trends?*
Yes. The same request can ask it to identify notable changes in segment mix and to flag customer concentration risks, drawing on the business relationships data.

*How does the request change for a group of peers?*
A competitive analysis looks for relative attractiveness within a sector. Ask Claude to rank the companies by revenue growth and margin expansion, and to calculate each one's PEG ratio, which relates its P/E ratio to its growth.

*Is there a way to see who is winning and who is slipping?*
Ask Claude to identify the peers that are gaining market share, judged by their relative growth rates, and to flag any company whose margins are declining.